**`grant_type=refresh_token` at Zoom's token endpoint**

`https://zoom.us/oauth/token` refreshes a Zoom OAuth token when an app POSTs a form-encoded body with `grant_type=refresh_token` and `refresh_token=<token>`. Two headers go with it: `Authorization: Basic` followed by the base64 encoding of `CLIENT_ID:CLIENT_SECRET`, and `Content-Type: application/x-www-form-urlencoded`. The partner-built Zoom plugin in anthropics/knowledge-work-plugins shows the call this way in its token-lifecycle guide:

```javascript
const response = await axios.post(
  'https://zoom.us/oauth/token',
  qs.stringify({
    grant_type: 'refresh_token',
    refresh_token: refresh_token
  }),
  {
    headers: {
      'Authorization': `Basic ${Buffer.from(
        `${CLIENT_ID}:${CLIENT_SECRET}`
      ).toString('base64')}`,
      'Content-Type': 'application/x-www-form-urlencoded'
    }
  }
);
```